Fatima maintains a nightly data job for a weather service. She is setting up a sign-in rule for it and wants the rule tied to one specific non-human account that she names in advance.

The Claude API's beta reference for federation rules, part of workload identity federation, has an object for this: `BetaServiceAccountTarget`. Its description reads "Bind to a fixed service account by ID." Fatima therefore identifies the service account by its ID, and the binding is to that fixed account.

This object has a different job from `BetaFederationRuleMatch`, which decides whether an incoming JWT (JSON Web Token) qualifies. The match object checks the token, while the target object names the service account.

Fatima creates the rule with `POST /v1/organizations/federation_rules`. That call requires an OAuth access token with the `org:admin` scope and does not accept Admin API keys.